**Can someone show a Python loop that builds Claude's streamed tool input manually, without relying on the SDK to assemble it?**

With the Anthropic Python SDK, hold one string per content block in a dict keyed by `event.index`. Create the entry when a `tool_use` block starts, extend it on each `input_json_delta`, and parse it defensively at the stop event:

```python
import json
import anthropic

client = anthropic.Anthropic()
tool_inputs: dict[int, str] = {}

with client.messages.stream(
    model="claude-opus-5-6",
    max_tokens=1024,
    tools=[{
        "name": "get_weather",
        "description": "Get current weather for a city",
        "eager_input_streaming": True,
        "input_schema": {
            "type": "object",
            "properties": {"city": {"type": "string"}},
            "required": ["city"],
        },
    }],
    messages=[{"role": "user", "content": "Weather in Paris?"}],
) as stream:
    for event in stream:
        match event.type:
            case "content_block_start" if event.content_block.type == "tool_use":
                tool_inputs[event.index] = ""
            case "content_block_delta" if event.delta.type == "input_json_delta":
                tool_inputs[event.index] += event.delta.partial_json
            case "content_block_stop" if event.index in tool_inputs:
                raw_input = tool_inputs[event.index]
                try:
                    parsed = json.loads(raw_input)
                except json.JSONDecodeError:
                    print(f"Invalid tool input: {raw_input}")
                else:
                    print(f"Tool input: {parsed}")
```

The `event.index in tool_inputs` check skips stop events from blocks that aren't tool calls.